**Q: Our designers already have a full custom meeting screen mocked up, so I was planning to build that first in our Android app and sort out the Zoom plumbing afterward. Is that the order the Zoom plugin recommends?**

No, it recommends the reverse. The `zoom-meeting-sdk-android` skill in the partner-built Zoom plugin (anthropics/knowledge-work-plugins) advises starting with the Zoom Meeting SDK's default UI and using it to validate your first successful join or start of a meeting. The switch to custom UI should come only after three things are stable: authentication, meeting state transitions and permissions. For your project, that means proving a join or start works with the default interface before building the designers' screen.